**Why state filing dates must be confirmed fresh**

States revise fee structures, reclassify filing categories, and sometimes switch between fixed due dates and anniversary-based schedules, so a stored deadline can go stale. That is the reasoning Anthropic gives for a rule in the corporate-legal plugin of its claude-for-legal repository: check each entity's present schedule with its registered agent or the Secretary of State rather than trusting a cached one. The rule appears in the entity-compliance skill, which also says to update recorded dates when the registered agent sends reminders.